The `subject_claim` field of an `auth.issuers` entry defaults to `sub`, and the `groups_claim` field defaults to `groups`. On a self-hosted Claude Managed Agents server, the first names the token claim that identifies a single sign-on caller, and the second names the claim that lists that caller's groups. Either value is read as a JSON Pointer into nested claims when it begins with `/`.

```yaml
subject_claim: oid
groups_claim: /membership/groups
```